The Accounting Email Listener, a Python Gmail script in the email-agent demo of anthropics/claude-agent-sdk-demos, has two fixes for authentication issues. One is confirming that `credentials.json`, the OAuth credentials downloaded from the Google Cloud Console, sits in the correct location, which is the email-agent directory. The other, if needed, is deleting `token.pickle`, the saved Gmail authentication token, and authenticating again.